An IPv6-only machine can't receive Anthropic's verdict requests, and neither can one that sits in a private, loopback, or carrier-grade NAT range, since those ranges are turned away at connect time. Writing `localhost` or an IPv6 address as the URL's host also leads to refusal. What works is a publicly routable host with an IPv4 address, the one Anthropic chooses even when IPv6 is present too. These are the addressing requirements for an Inference hooks endpoint (Claude Enterprise only).